**Q: Long session, lots of events. How do I fetch the rest, and how do I know I've reached the end?**

Use the cursor. In Claude Managed Agents on Amazon Bedrock (beta), the List Events endpoint, `GET /anthropic/v1/sessions/{session_id}/events`, returns a `data` array of events and, when more results exist, a `next_page` string that starts with `page_`. Pass that value as the `page` query parameter on your next request:

```
GET /anthropic/v1/sessions/{session_id}/events?page=page_N
```

Here `page_N` stands for the `next_page` value you received. The cursor is opaque, so send it back unchanged. When there are no more results, `next_page` is omitted from the response, and that is your signal to stop. The `limit` parameter sets the maximum results per page, with a default and a maximum of 1000.